**My manager asked for two things this week: numbers on whether our engineers are really picking up Claude Code, and a rate limit on one team's workspace. I assumed rate limits were read-only by API. Where do I start?**

You need two different Claude Platform APIs, and the second isn't purely read-only.

For the adoption question, use the **Claude Code Analytics API**, which monitors developer productivity and Claude Code adoption.

For the limit, use the **Rate Limits API**. It reads the rate limits configured for your organization and for its workspaces, and it also sets workspace rate limits.

Check your platform first. On Claude Models on Google Cloud (Anthropic managed), only the Rate Limits endpoints that read limits are listed as callable. On Claude Platform on AWS, neither API is among the available Admin API endpoints.